A researcher's Claude Code plugin only needs to look at the current configuration so it can adjust what it shows. She planned to start a process that prints the settings file, and wonders what will work under her university's managed setup.

Where Claude Code's sec-default mod is seated, as it is on a machine with managed settings, a person's mod (a plugin whose behaviour lives in a hooks module) reads settings with `$.settings.read`. Her original plan would be refused, because a person's mod runs no process, command or script call that names a settings file, apart from an allowed command under way and the user file under `allowModsToWriteUserSettings`. Any other settings event that a plugin raises passes only when a person caused it.